In Anthropic's Data Analyst plugin, the magnitude checks of the `/validate-data` skill are sanity questions asked of key numbers, and they cover growth rates, averages and percentages. For growth rates, the skill asks whether 50%+ month-over-month growth is realistic or whether there is a data issue. For averages, it asks whether the figure is reasonable given what is known about the distribution. For percentages, it asks whether the segment percentages sum to about 100%.